An editor named Ines wants to know in advance whether Claude can judge if her tool's article summaries capture the right tone. She has been debating it with colleagues for a week without running anything.

The debate cannot answer it. According to the Claude Cookbook recipe "Building evals" (March 3, 2024), the only way to know whether a model-based grader can do a good job on your task is to try. Model-based grading means giving Claude an output plus a rubric describing a correct answer and having it return a verdict. The recipe says to try it out and read some samples to see if the task is a good candidate. Ines can write rubrics for a batch of summaries, run Claude as the grader, and then read a selection of the graded results herself to decide whether the verdicts hold up.